**When the connect form offers to include a plugin**

While setting up HubSpot for Claude Tag, an admin may see a selected box in the connect form that offers to include a plugin. It should stay selected, since the plugin is what lets Claude know how to call the API. Should the box not appear, the fallback is the Skills and plugins tab in the Claude Tag admin settings. The item to add there is the HubSpot plugin from Anthropic's plugin marketplace.